MCP servers declared on a Claude Managed Agents agent come without authentication, so the session has to bring it. A session does that by attaching vaults, the objects containing credentials for those server URLs, and it may attach one or several. In the Go SDK's beta API, the vault IDs travel with the agent reference and the environment ID:

```go
params := anthropic.BetaSessionNewParams{
    Agent: anthropic.BetaSessionNewParamsAgentUnion{
        OfString: anthropic.String(agent.ID),
    },
    EnvironmentID: environment.ID,
    VaultIDs:      []string{vault.ID},
}
session, err := client.Beta.Sessions.New(ctx, params)
```

The list of attached vaults is the `VaultIDs` field.